**Does Claude write the required fields first and fill in the optional ones afterward?**

*That's how I pictured structured outputs working on Claude Mythos 5.2.*

No. Claude Mythos 5.2 follows the order in which your schema lists its properties, and being required or optional doesn't change a property's position. The same holds for Claude Mythos Preview and every model with a version number of 5.5 or lower. Writing only goes forward: Claude is free to pass over an optional property, and after it has written a property listed later, the skipped one can no longer be added. An optional property placed ahead of a required one can therefore be lost even when your input supplies its value, so list optional properties after the required ones.